Section 9.4.8, Tabulation of Individual Participant Data, in Anthropic's clinical-trial-protocol skill (anthropics/healthcare) puts participant-level data in appendix listings rather than summary tables. Six kinds are included: demographics, adverse events (AEs), concomitant medications, laboratory data with CTCAE (Common Terminology Criteria for Adverse Events) grade, efficacy endpoints and protocol deviations. Besides all AEs, there are separate listings for serious AEs, AEs leading to discontinuation, and deaths with narratives. Listings are sorted by treatment group, then subject ID, then visit or date. They support summary tables, regulatory inspection and the identification of individual participant patterns.